The Claude API restrictions on limited sandboxes in Claude Managed Agents (beta) turn on two factors: what a call does, and which Claude organization owns its API key. For a cloud sandbox with `limited` networking, some calls fail whichever organization the key comes from. Others fail only when the key is owned by an organization other than the one that runs the session.